**`stop_details` types in the beta Claude Messages API**

`stop_details` gives structured information about why output stopped. Apart from `refusal` and `pause_turn`, its `type` in the beta Claude Messages API can be:

- `max_tokens`: the response reached `max_tokens`.
- `server_timeout`: the response reached the server timeout.
- `end_turn`: the model reached a natural stopping point.
- `tool_use`: the model called one or more tools.
- `stop_sequence`: the model wrote a stop sequence.
- `compaction`: the server compacted the conversation.
- `model_context_window_exceeded`: the turn filled the model's context window.
- `schema_enforcement_failed`: the output didn't match your schema.

The field is `null` when the `stop_reason` has no additional detail to report.